**What a routed custodian supplies in portfolio-rebalance-review**

In Claude for Financial Advisors, Anthropic's plugin for advisors, the portfolio-rebalance-review skill pulls a household's holdings from one chosen system, called the routed system. When that system is the custodian, two of its data sets feed the review. Positions give the holdings, each with quantity and market value. Tax lots give the cost, holding period and unrealized gain or loss for each lot, which the review uses to split short-term from long-term.